**What does `--web` do on `ant beta:sessions connect`? Guessing it prints a link to the hosted Console?**

Close, but the viewer is served from your own machine. With `--web`, the `ant` CLI serves the Claude Console's session viewer locally and opens your Claude Managed Agents session there instead of in the terminal. Leave the flag off and `ant beta:sessions connect` attaches your terminal to the session, where you follow it live, send messages, and allow or deny tool calls waiting for approval. The command and its `--web` flag both shipped in `ant` CLI version 1.32.0 on September 10, 2026.